**Q: The update call in Claude's User Profiles API is a POST, so I assume it replaces the whole record and I have to resend every field or lose it. Correct?**

No. The Update User Profile endpoint changes the details of a user profile and leaves the fields that you don't send as they are:

```
POST /v1/user_profiles/{user_profile_id}
```

If only one detail about an end customer has changed, you can send that field alone, and the remaining stored values stay put. Note the difference in paths: `POST /v1/user_profiles` with no ID creates a new profile, while the same method with `{user_profile_id}` in the path updates an existing one.